An `Attachment` object in hillclimb state schema v2 (the claude-api skill's eval report format) points to an artifact through three fields, and only `ref` lacks the optional marker:

```ts
{
  kind?: "image" | "svg" | "html" | "pdf" | "json" | "text" | "code"
       | "file" | "url",
  ref:  string,
  alt?: string,
}
```

`kind` accepts nine values, and when it is omitted it is inferred from `ref`. `ref` locates the artifact, and `alt` is an optional string.